"The bottleneck was not model availability," said Marco Di Dio Roccazzella, who located it instead in "model trustworthiness inside multi-step agentic workflows at enterprise scale." He is Global Managing Director of the Data and AI Business Line at JAKALA. Before choosing Claude, the company had over ten years of in-house work behind it, amounting to hundreds of AI/ML models for propensity, segmentation, marketing mix modeling, geospatial analytics, and recommendations, and it needed a trustworthy reasoning engine to scale them across regulated industries.